**The `skill` object in a `skills/get` result**

The `skill` object returned by the MCP method `skills/get` is a skill entry. SEP-2640 (Skills Extension, created 2026-04-23, Final) defines it as identical in shape and meaning to an entry of `skills/list`, the method that enumerates a server's Agent Skills. Its fields are `uri`, `frontmatter` and `resources`, under the same rules. In the SEP's example, shortened here to one resource, the result has `"resultType": "complete"` and each resource lists `uri`, `digest` and `size`:

```json
{
  "jsonrpc": "2.0",
  "id": 5,
  "result": {
    "resultType": "complete",
    "skill": {
      "uri": "skill://pdf-processing/SKILL.md",
      "frontmatter": {
        "name": "pdf-processing",
        "description": "Extract, fill, and assemble PDF documents",
        "metadata": { "version": "2.1.0" }
      },
      "resources": [
        {
          "uri": "skill://pdf-processing/SKILL.md",
          "digest": "sha256:d5e6f7a8...",
          "size": 5120
        }
      ]
    }
  }
}
```